A conclusion backed by evidence, instead of raw data, is what a main agent gets from a subagent it calls as a tool, and that "Returns" entry is the single departure from the usual tool template in Anthropic's single-agent-loop-kit. Each call starts the subagent in a fresh context, hands it one brief and comes back once the work is finished. Step 4 of the kit's skill asks that such a tool describe when it should be used and take its name from its job (`diagnose_device`, not `call_diagnostics_agent`). The specification is written first, in `templates/tool_spec.md`.